**The minimum needed to join a Zoom Video SDK session on Linux**

A session name, a user name and a JWT token must be supplied before a C++ app can join a session through the Zoom Video SDK for Linux. A password is not on that list, since it is optional. The three mandatory values go into `sessionName`, `userName` and `token`, and the password, when there is one, into `sessionPassword`. These are members of `ZoomVideoSDKSessionContext`, the struct handed to `joinSession`.

```cpp
IZoomVideoSDKSession* join(IZoomVideoSDK* sdk, ZoomVideoSDKSessionContext& context,
                           const zchar_t* name, const zchar_t* user,
                           const zchar_t* jwt) {
    context.sessionName = name;
    context.userName = user;
    context.token = jwt;
    return sdk->joinSession(context);
}
```